Scientists who need to give a data engineer working code for parsing instrument files can export a standalone Python script. Production-ready for data pipelines, runnable in Jupyter notebooks, documented inline and dependent on nothing external beyond pandas/allotropy: those are the qualities claimed for it by the skill that produces it. That skill is instrument-data-to-allotrope, in the bio-research plugin of Anthropic's knowledge-work-plugins repository, and the export takes an input file, a vendor and an output path:

```bash
python scripts/export_parser.py --input "data.csv" --vendor "VI_CELL_BLU" --output "parser_script.py"
```